**No Anthropic host to allow for a link-style button**

A page can show "Link your Claude account" with its logo while its Content Security Policy names no Anthropic host. The reason lies in the markup: the logo is part of the element that a developer drops wherever the button belongs. That element is the `<a class="claude-button">` link of the Claude Platform OAuth beta. The form version is a separate case, because a submit button needs `https://auth.claude.com` in a `form-action` directive where the policy has one.